Live translation is a feature of the Claude mobile apps for in-person conversations between two people who speak different languages. The two share a single phone, and Claude displays each translation on the screen while also speaking it aloud. The feature is in beta on the Pro, Max, and Ultra plans, in Claude for iOS (iPhone only) and Claude for Android. Claude can make mistakes when it translates, so live translation should not be relied on in medical, legal, or emergency situations.